Why would a PDF of photographed book pages be impossible to cite, even with `"citations": {"enabled": true}` on its `document` block? If the file is a scan with no extractable text, its pages are only images, and the Claude API citations feature can't cite images. The feature returns passages of text that support each claim, and for a PDF that text comes from what the API can extract from the file. This limit belongs to the citations feature, which every active Claude model supports.